# A Tour of a PDF Agent Skill Directory

The listing below shows what a complete Agent Skill on Claude Platform might look like on disk.

```text
pdf/SKILL.md
pdf/FORMS.md
pdf/reference.md
pdf/examples.md
pdf/scripts/analyze_form.py
pdf/scripts/fill_form.py
pdf/scripts/validate.py
```

The tour starts at `SKILL.md`, which holds the main instructions and is loaded when the Skill is triggered. A basic Skill consists of this file and nothing more: YAML frontmatter with metadata, followed by Markdown instructions.

```markdown
---
name: pdf-processing
description: Extract text and tables from PDF files, fill forms, merge documents. Use when working with PDF files or when the user mentions PDFs, forms, or document extraction.
---

## Overview
For advanced features, see ./reference.md. If you need to fill out
a PDF form, read ./FORMS.md and follow its instructions.
For usage examples, see ./examples.md.
```

The `description` has two sentences. The first lists capabilities, and the second, opening with "Use when", names the triggers.

The body works differently. It acts as an overview that directs Claude to detailed materials by path, in the way a table of contents directs a new hire through an onboarding guide. This arrangement is called progressive disclosure.

Next come the bundled files that authors add as a Skill grows. `FORMS.md` is a form-filling guide, `reference.md` is an API reference, and `examples.md` collects usage examples. Claude loads each one only when needed.

The last stop is `scripts/`. `analyze_form.py` is a utility script that is run rather than loaded. `fill_form.py` fills forms, and `validate.py` performs validation.